Separate rate limits or separate configurations on Microsoft Foundry do not require switching to a different Claude model. You can deploy the same model again and give the new instance its own name, for example keeping the default model ID for one and using `my-claude-deployment` for another. Callers then choose between them through the `model` parameter. These differently named instances are deployments.